Release tooling at a car-rental company stamps the version onto everything it ships, so the fleet plugin's manifest ends up declaring `"name": "fleet.tracker v2"`. The Claude Enterprise Plugins API turns the upload away with `400`.

Two characters are responsible: the dot and the space. In `.claude-plugin/plugin.json`, the `name` field takes lowercase letters, digits and hyphens only, up to 64 characters. The letters may come from any alphabet, so the Athens office could name a plugin in lowercase Greek. Uppercase letters, spaces, underscores and all other punctuation are rejected.

A value that passes is:

```json
{
  "name": "fleet-tracker-v2"
}
```

The check runs when a plugin is created and again whenever a version is uploaded, so the fix belongs in the stamping step, not in a one-off edit.